**Which changes force a complete prompt-cache rebuild on the Claude API?**

Two kinds do so on every model: changing the tool definitions and switching models. Either invalidates all three cache tiers, which are tools, system and messages. For tool definitions, adding, removing and reordering all count, so sending the same tools in a different order is enough to lose everything. Tools render first in the prompt, and a change there affects all that follows.

No other change is a full rebuild across all models. A `thinking` or `effort` change can reach the tools and system caches, but only on models that render the thinking configuration ahead of them. Keep the tool list's order deterministic between requests.